Identifying requirements, managing supply chain risks, defining agent boundaries and defending against prompt injection are, in that order, the first four steps Anthropic recommends for implementing an AI agent securely. Anthropic's position is that successful agent implementation needs a defined process that can be repeated, resting on an underlying security architecture. These four steps open the phased agent implementation workflow in the company's guide "Zero Trust for AI Agents."